A solar installer's quote-drafting server writes its identity token to disk once at startup. The first trade for Claude API credentials succeeds. The second, with the same still-valid token, is refused.

Decoding the JWT shows a `jti` claim, and that triggers replay protection in Workload Identity Federation. An assertion (the JWT sent to `POST /v1/oauth/token`) that carries `jti` can be exchanged only once for each issuer, and Anthropic rejects a repeat of the same `jti` as a replay. The issuer's `check_jti` field controls this check and is enabled by default. Assertions with no `jti` claim are not subject to it.

The server needs a new JWT with a new `jti` for each exchange. The SDK rereads the file named in `ANTHROPIC_IDENTITY_TOKEN_FILE` on every exchange, so a token that rotates on disk is picked up. The file only has to be refreshed before the next exchange.